**For Zoom's device flow I just need the Client ID and Client Secret, and the access token is good for an hour. Correct?**

Correct on both points. The OAuth guide in the partner-built Zoom plugin (Anthropic's knowledge-work-plugins repository) lists two required credentials for the Device Authorization Flow, the flow for devices without a browser: a Client ID and a Client Secret. It gives the access token a lifetime of 1 hour. The refresh token is less predictable. Its lifetime varies, and while about 90 days is common for some user-based flows, the guide says to treat that figure as changeable behavior, not as a guarantee.